Priya Raman's pilot at a university press is over. A small group has been using chat and Cowork as one combined experience, and now the rest of the staff are due to join. As the admin, she had planned simply to make it available without saying anything and let people discover the difference on their own.

She has arrived at the fourth and final stage of moving an organization to unified Claude, the experience that brings chat and Cowork together. The Claude Academy collection "Move your organization to unified Claude," written for Enterprise Owners, admins and security teams, titles this stage "Roll out to everyone." It has two actions: tell people what changes, and give them a first task. Priya therefore replaces her silent launch with a message to staff that explains what is different and includes one task for them to try first.